**Update Bundle error codes**

Update Bundle, the Claude API's beta Claude Tag endpoint for editing a Bundle (a named set of access for Claude in Slack), puts its specific error codes in `error.details.error_code` of the response body. It can also return the general HTTP errors. The codes by status are:

- HTTP 400: `bundle_attachment_not_supported`, `bundle_on_call`, `cmek_not_ruled_out`, `cmek_operation_unsupported`
- HTTP 403: `api_key_scope_missing`, `claude_tag_writes_not_enabled`, `compliance_configuration_restricted`, `organization_level_scoped_api_key_required`, `remote_sessions_not_enabled`
- HTTP 409: `slack_channel_set_up_settings_conflict`